**Connecting a GCC High or DoD tenant to Claude Desktop**

An organization on a US Government cloud has two routes to Microsoft 365 from Claude Desktop on third-party inference. Using the remote connector that Anthropic hosts means asking an Anthropic representative about a separate connector deployment. The other route is the local connector, which runs on users' devices and includes US Government cloud support already. For GCC High and DoD, the administrator configures that local connector by setting `azureCloud`.